ID checks, biometric liveness and face matching are the three methods that a plugin listing in the Claude marketplace gives for verifying an individual's identity. A user asks for verification in natural language, and Claude has access to the methods through a Model Context Protocol (MCP) server. By the listing's own account, that server is the Didit MCP server.